**ZDR, HIPAA, both or neither for Claude's file storage?**

*Short version, please. I mean the feature where you upload a file once and reuse its ID.*

Neither. That feature is the Files API on Claude Platform: you upload a file, receive a `file_id`, and refer to that ID in later requests. Its endpoint, `/v1/files`, has the status "Not eligible" for zero data retention (ZDR) and the same "Not eligible" status for HIPAA, so data you send there falls under neither arrangement. On the retention side, an uploaded file stays in storage until it is explicitly deleted or reaches its configured expiration.